A `400` error greets a Go developer at a moving company each time her report asks for Claude costs per project and keeps a leftover setting that narrows results to one RBAC group. Her date range and bucket width are well within the limits.

The combination is the cause. When a Usage and Cost Analytics API request groups by project or project tag (beta, header `analytics-usage-cost-2026-08-24`), it can't also group by `rbac_group_id` or filter with `rbac_group_ids`. In Go and in other languages, the filter to look for is spelled as follows:

- Go: `RBACGroupIDs`
- C#: `RbacGroupIds`
- Java: `rbacGroupIds`
- PHP: `rbacGroupIDs`
- cURL: `rbac_group_ids[]`

To keep one row per project, she leaves `claude_project_id` in `GroupBy`, removes `RBACGroupIDs` from the request, and checks that `rbac_group_id` isn't among the grouping values.